A data engineer named Yelena loads Claude for Government usage exports into a warehouse. One morning her check fails because an end timestamp in a file is an hour in the middle of the day, while earlier files all ended at midnight.

The column is `period_end_utc`, in the CSV files from the **Analytics** page of the tenant admin portal (in beta). Its value is midnight after the last day that the line covers, or the hour that the figures run up to, if that hour is earlier. Because the page includes today's usage and runs one to two hours behind, a range ending today can stop at such an hour.

The **This table** file is the exception: there `period_end_utc` is always midnight. Yelena relaxes her check for the other files.